**Same tools, two calls a minute apart, and the token count jumped from one usage field to another. What am I looking at?**

That is prompt caching working on your tool definitions. Suppose the last tool in the `tools` array of your Claude Messages API request has `"cache_control": {"type": "ephemeral"}`. On the first request, the definitions are written to the cache, and `cache_creation_input_tokens` reflects the token count of all of them. On later requests within the cache lifetime, those same tokens are reported under `cache_read_input_tokens` instead.

A one-minute gap is inside the default 5-minute lifetime, so your second call read what the first one wrote. Both fields are in the response's `usage` block.